**`needs a fast GPU` in `claude plugin validate` output**

`needs a fast GPU` is a message that `claude plugin validate` prints when a Claude Code mod's shader is too heavy for the GPU. In that case the mod's backdrop in the Desktop app's Code tab may show only the `Svg` that the `Shader` element wraps. Simplify the shader until the message changes to `runs on any GPU`. The output ranks lines by cost, so begin with the ones ranked most expensive. A passing result for the `glow` example mod contains:

```text
shader hooks/glow.ts: runs on any GPU
```